**I'm writing a pre-flight checklist for joining our Claude Enterprise and Claude Console orgs under one parent. What has to be true first?**

Four conditions control whether the **Merge organizations** section shows up. Your organization needs a parent organization. It also needs a verified domain, which you get from the **Verify your domain(s)** step of single sign-on (SSO) setup. It must not be a hybrid deployment, and the parent must not be enrolled in Centralized Management, because either one hides the section. Add the person and the place to your list too: the primary owner of the Claude Enterprise organization signs in to claude.ai, opens the Organization and access page under **Organization settings** (`claude.ai/admin-settings/organization`), and links the two organizations from there.